About 43 MiB of base64 can travel in one message to the decider process, because a request body of up to 32 MiB (the largest `max`) goes whole in a single, unchunked `body` frame. The body and the frame both stay with the proxy until the decider has read them, which explains the bound on how many body bytes are held together. This is documented as a known limitation of `srt-proxy`, the proxy-only mode of Anthropic's Sandbox Runtime.